`visitNull()`, `visitBoolean(boolean value)` and `visitNumber(Number value)` are methods to override on a `JsonValue.Visitor` in the Anthropic Java SDK, one per JSON type. Passing the visitor to `accept(...)` on a `com.anthropic.core.JsonValue`, such as an undocumented property of a response `message`, returns whatever the visitor method returns. Types left unhandled go to `visitDefault`, which throws by default.

```java
JsonValue property = message._additionalProperties().get("secretProperty");

String result = property.accept(new JsonValue.Visitor<>() {
    @Override
    public String visitNull() {
        return "It's null!";
    }

    @Override
    public String visitBoolean(boolean value) {
        return "It's a boolean!";
    }

    @Override
    public String visitNumber(Number value) {
        return "It's a number!";
    }
});
```